# Decision Guide: Matching a Zoom Virtual Agent Web Symptom to Its Checks

Anthropic's knowledge-work-plugins repository on GitHub contains the Zoom plugin, a partner-built plugin for Claude. The web troubleshooting guide in the plugin's virtual-agent skill sorts common problems into four categories, and identifying the category decides which checks apply.

**Is `window.zoomCampaignSdk` undefined, or is CSP (Content Security Policy) blocking the SDK?** These are two of the four categories, and each has its own entry in the guide. The questions below cover the other two categories, a campaign that does not trigger and third-party link behavior.

**Does the campaign fail to trigger?** The guide prescribes two lines of investigation. First, validate the campaign's targeting rules and its page conditions. Second, inspect the network calls, including the config and style responses.

**Is the problem with links to third parties?** The guide's advice here has two parts, and the first carries a condition. When startup triggers external links, avoid fragile `defer` script behavior, where `defer` is the script attribute that postpones a script's execution. The second part is a preference for explicit handling of two link flows: links that use `target="_blank"` and code that calls `window.open`.

The two entries differ in kind. The campaign entry lists things to validate and inspect, while the third-party link entry states what an implementation should avoid and what it should prefer.